Once a user has chosen whether to enable a Claude Code plugin and which validation mode to use, those choices are stored as YAML frontmatter at the top of a markdown settings file. Yes becomes `enabled` true and No becomes false, while `validation_mode` takes strict, standard or lenient. Two further fields have values already written in:

```yaml
max_file_size: 1000000
notify_on_errors: true
```

Below the frontmatter, a markdown body names the configured mode and says, "To modify settings, edit this file and restart Claude Code." This template comes from `create-settings-command.md`, the example command in Anthropic's plugin-dev toolkit.